**Users keep telling me their MCP tools vanish in the Office agent. Can our OpenTelemetry traces show whether the servers connected?**

Yes, if those users sign in with a Claude account; the `mcp.*` attributes are absent on Amazon Bedrock, Google Vertex AI and gateway deployments. Look at the root `agent.query` span. Compare `mcp.configured_count`, `mcp.connected_count` and `mcp.failed_count` to see how many servers were set up, connected and failed. For the MCP registry fetch, `mcp.fetch_status` reports `success`, `error`, `timeout`, `no_auth` or `not_attempted`, while `mcp.fetch_duration_ms` and `mcp.fetch_http_status` give its duration and HTTP status code. For details, read `mcp.servers`, a [content] attribute (user-generated data) with serialized server names, tool counts and error messages.